# Pre-launch checklist for a tool-using agent on Claude Sonnet 5.6

Work through these items before an agent built for Claude Sonnet 5.5 goes live on Claude Sonnet 5.6.

- [ ] **The effort level is a deliberate choice.** Requests that leave effort unset run at `medium` on Claude Sonnet 5.6. The same requests ran at `high` on Claude Sonnet 5.5. An agent that should remain at `high` has to set that level explicitly.

- [ ] **More than one effort level has been measured.** The amount of thinking behind a level name differs from model to model. Run several levels against the agent's own tasks.

- [ ] **The strict tool count has been revisited.** Schema complexity limits are higher on Claude Sonnet 5.6, where one request can have 256 strict tools. The limit on Claude Sonnet 5.5 is 20, so a workaround built for that limit may no longer be needed. Apply tool changes in new conversations, because on Claude Sonnet 5.6 changing the tools that precede a returned thinking block causes a 400 error by default.

- [ ] **Important tool results are saved early.** This item applies if the agent uses context editing, the beta feature that can clear old tool results. Only Claude Sonnet 5.5 is warned before the clearing. On Claude Sonnet 5.6, confirm that anything the agent needs later is saved in time.

- [ ] **Planning prompts request timelines.** Claude Sonnet 5.6 makes rough time estimates from its approximate writing speed, which the API gives it in a short note added to the system prompt. For a task that you give it, the estimate usually assumes that the model does the work. Its plans might also omit timelines and waiting periods, such as for a rollout. A prompt that needs a timeline should ask for one and say who will do the work.